Someone new from the client's side joined a meeting last week, and the owner of an event rental company never added that person to her customer database. She wonders whether a deal cleanup would notice, and whether it would add people without asking. The crm-autopilot skill in Anthropic's Small Business plugin covers this in its made-up cleanup example. A calendar event on Apr 20, a legal review walkthrough, included `maria.chen@acme.com`, who was neither on the deal nor in HubSpot.

Under the associated contacts item, the skill proposes to create the contact and associate it with the deal. That proposal is item 6 in the same numbered review list as the other changes, so contact creation shares one approval cycle with them. Maria Chen's contact is created and added to the deal only after the user approves.